The values file is edited and the new signing files are in the cluster, but the warehouse-sensor team at a cold-storage operator still has its old certificate. One step remains for its Helm-installed Claude Enterprise MCP tunnel, which uses a self-supplied certificate authority (CA): running the setup component so that it issues a server certificate from the CA that `certificates.caSecret` now names.

Upgrade with `setup.force=true` at the chart version and digest from your records, using your install's name if it isn't `mcp-tunnel`:

```bash
helm upgrade mcp-tunnel \
  oci://us-docker.pkg.dev/anthropic-public-registry/charts/tunnel:<chart-version>@<chart-digest> \
  -n mcp-tunnel \
  -f values.yaml \
  --set setup.force=true
```

With Argo CD, run one full sync with `setup.skip: false` instead, then set it back to `true`. Do this in each cluster.

This step puts the new certificate in service, and `helm rollback` doesn't undo that. An Owner must have added the new CA to the tunnel beforehand.